Users of Farah's document server often ask Claude to tidy a file without saying that the changes should be saved, even though the server has an editing tool. She wants the instructions to name that tool every time.

A prompt on a Model Context Protocol (MCP) server, a pre-written instruction template, can direct Claude to the server's own tools. Claude Academy's example "format" prompt does this for a document server. It takes a document ID, asks for markdown with headers, bullet points and tables as necessary, and names `edit_document`. In Python, the function body holds text like this:

```python
prompt = f"""
Your goal is to reformat a document to be written with markdown syntax.

The id of the document you need to reformat is:

{doc_id}

Add in headers, bullet points, tables, etc as necessary. Feel free to add in structure.
Use the 'edit_document' tool to edit the document.
"""
return [base.UserMessage(prompt)]
```

Farah substitutes the name of her own editing tool if it differs.